**Which Claude models need an opt-in before thinking text is shown?**

*Planning a reasoning panel next to the answer. Is adaptive thinking alone enough to fill it?*

Not on Fable 5/5.1/5.2, Mythos 5/5.1/5.2, Opus 4.7+ or Sonnet 5+. On those models the `display` option of the Claude API's `thinking` parameter defaults to omitted, which leaves the thinking text empty. Request a summary explicitly, as in this Python SDK example:

```python
with client.messages.stream(
    model="claude-opus-5-6",
    max_tokens=64000,
    thinking={"type": "adaptive", "display": "summarized"},
    messages=[{"role": "user", "content": "Compare two sorting algorithms"}]
) as stream:
    for event in stream:
        if event.type == "content_block_delta":
            if event.delta.type == "thinking_delta":
                print(event.delta.thinking, end="", flush=True)
```

Design the panel with timing in mind: on Claude Opus 5.6 and Claude Sonnet 5.6, a summary arrives only when its thinking block finishes.